**Which field maps a classic claude.ai project ID to the ID of its upgraded version? I want to migrate my tag table automatically.**

No such field exists, so you have to obtain the new ID separately. An upgrade creates a project in the new projects experience with its own ID, and no field links it to the archived classic project's ID.

For a single project, open the upgraded project in claude.ai and copy the part of the URL that follows `/project/`, stopping before any question mark. For many projects, use **Export CSV** on the spend by project or tag page, the Claude Enterprise Analytics API, or List projects in the Compliance API. Then use that ID with the beta project tag endpoints.